"Delete stored reflections" is the control that removes saved monthly recaps in Claude, the usage summaries on the Reflect page (Free, Pro, Max and Ultra plans). It is the last item on that page. Open your recap, select "Delete stored reflections," then select "Delete." The action removes the stored recaps of the account you are using, for all periods and on all your devices, and it can't be undone. In some cases, a recap can stay stored for longer.